**Two teammates, two different EFS instructions**

*One teammate tells me the Claude Console makes the Enterprise Frontier Safeguards profile for us. Another says we must create it ourselves. We have nothing approved yet. Who's right?*

Either could be, since it turns on whether the Console asked about your end users. For a whole application on Claude Platform with no approved user profile:

- **The Console asked:** answering **No** with Enterprise Frontier Safeguards (EFS) selected creates or selects the profile. You then copy its ID and wait for Anthropic's approval.
- **The Console didn't ask:** you create an `application` user profile and request EFS approval for it.

Find out what the person who set up the workspace saw. The single-profile path also requires that you hold the key and bucket.